Screens for a homework-feedback service are being inventoried, and two of them involve Claude: one where teachers enter the app, and one in the billing settings where a school connects its Claude organization. The developer wonders whether each screen needs its own visual treatment. Claude Platform OAuth provides exactly two Claude buttons, one for each purpose. The sign-in button is for signing in with Claude, so it belongs on the entry screen. The Linked billing button serves the Linked billing feature, so it belongs in the settings. Both buttons have the same design: each is an `<a>` element with the `claude-button` class and the Claude logo, and only the words and the `href` differ. Claude Platform OAuth is a Beta Service, so its endpoints, parameters and behavior can change, and it might not be suitable for production use.